Aisha, a data analyst, wants to stop her local database container when she logs out of Claude Code, but leave it running when she merely wipes the conversation or jumps to another session.

A `SessionEnd` hook, the handler that runs when a session ends, can make that distinction. Along with the common input fields it receives a `reason`, and a matcher can filter on it:

| `reason` | Meaning |
| :- | :- |
| `clear` | The `/clear` command cleared the session |
| `resume` | Interactive `/resume` switched the session |
| `logout` | The user logged out |
| `prompt_input_exit` | The user exited while prompt input was visible |
| `other` | Any other exit reason |

Aisha matches only `logout`:

```json
{
  "hooks": {
    "SessionEnd": [
      {
        "matcher": "logout",
        "hooks": [
          { "type": "command", "command": "./stop-db.sh" }
        ]
      }
    ]
  }
}
```

Her script must finish within the default 1.5-second timeout unless she raises it.